**Editing a memory store with AWS credentials**

A team that holds an AWS access key, secret key and session token can change a memory store (a container for agent memories) by passing the key pair to curl's `--user` option and the token in `x-amz-security-token`. This POST request rewrites the description:

```bash
curl https://aws-external-anthropic.$AWS_REGION.api.aws/v1/memory_stores/$MEMORY_STORE_ID \
    --aws-sigv4 "aws:amz:$AWS_REGION:aws-external-anthropic" \
    --user "$AWS_ACCESS_KEY_ID:$AWS_SECRET_ACCESS_KEY" \
    -H "x-amz-security-token: $AWS_SESSION_TOKEN" \
    -H "anthropic-workspace-id: $ANTHROPIC_AWS_WORKSPACE_ID" \
    -H 'Content-Type: application/json' \
    -H 'anthropic-version: 2026-10-21' \
    -H 'anthropic-beta: agent-memory-2026-07-22' \
    -d '{"description": "Release planning notes"}'
```

It is the Claude Platform on AWS form of the beta Update a Memory Store endpoint.